**Q: New to this. If I want to show Claude a sample answer in my prompt, what should that part of the prompt contain?**

An example in a prompt for Claude has three key elements:

1. A clear introduction that announces the example, such as "Here is an example input with an ideal response".
2. XML tags for structure, such as `<sample_input>` and `<ideal_output>`.
3. A concrete example that demonstrates the behavior you want.

In a prompt that asks Claude to classify tweets as "Positive" or "Negative", the three elements fit together like this:

```
Here is an example input with an ideal response
<sample_input>
Great game tonight!
</sample_input>
<ideal_output>
Positive
</ideal_output>
```

The first line is the introduction, the tags mark the input and the answer, and the tweet with its label is the concrete demonstration.